What does a team gain by going from single-player AI to multiplayer AI, and how should it get ready for the change? Claude Academy takes up both questions in one resource within its collection about people and AI agents working as one team. That resource carries a beta label in its title, which reads "Building effective human-agent teams (beta)".